Each AWS account, Google Cloud project or Azure subscription can be linked in only one place at once through the Verification Portal for Claude Platform. When a link exists elsewhere, perhaps in another organization that you own, repeated attempts achieve nothing. Look for the organization that holds it, and ask Anthropic support or your account team to move the account. The portal reports this situation as “This account is already linked somewhere else”.